**Q: If I bump retries for a single important Claude request in Python, do I have to reset the client afterward?**

There is nothing to reset if you use `with_options()`. In the Anthropic Python SDK, that method overrides client settings such as the timeout and the retry count for one call without mutating the client. Chain it just before the request:

```python
import anthropic

client = anthropic.Anthropic()

client.with_options(timeout=5.0, max_retries=5).messages.create(
    model="claude-opus-5-6",
    max_tokens=1024,
    messages=[{"role": "user", "content": "Hello"}],
)
```

This Claude API request runs with a 5-second timeout and up to 5 retries. Later calls made directly on `client` keep its original settings, which in this example are the defaults: a 10-minute timeout and 2 retries.